The Organization settings menu in Claude received a new design that Anthropic announced in the Claude changelog on Dec 10, 2026. The entry, titled "Organization settings has a new menu", listed Claude as the product and Team and Enterprise as the account types. At the time of the announcement, Anthropic described the new menu as rolling out on those two plans.